**Claude Code: "another Claude Code process is refreshing it"**

`Could not refresh your login because another Claude Code process is refreshing it` is a Claude Code runtime message about a collision: this process tried to refresh the login while a second Claude Code process was doing the same. A sibling message, `Failed to refresh OAuth token: another Claude Code process is refreshing it or exited mid-refresh`, reports the same conflict and adds the case where the other process quit partway through. The Claude Code error reference lists both under authentication errors.